A new sales development rep has been handed a target for the quarter: senior finance people at mid-sized logistics companies in one region. He has no list, and building one by hand from scattered websites would take days.

The RocketReach connector in the Claude marketplace builds prospect and lead lists from criteria about both the person and the employer. For the person, it can use title, seniority, department, location, skills and years of experience. For the company, it can use size, revenue and industry. His brief maps onto these directly: seniority covers "senior," department covers finance, location covers the region, and industry and company size cover mid-sized logistics firms. With RocketReach added to Claude, he can state those criteria in the conversation and build the list there.